**Async tools: same statuses, different timing**

The async tools feature of Claude Managed Agents, in beta under the `managed-agents-2026-04-01` header, leaves the vocabulary of a session as it was. It brings no new thread status, no new stop reason, and no new event type. Its effect is on timing: the points at which a thread's status changes are different. For the session as a whole, idle comes only when no thread is `running`.